**Q: I'm used to Google Cloud clients where I name a region every time. Is the location mandatory for `AnthropicGoogleCloud` too?**

It is optional. In `@anthropic-ai/google-cloud-sdk`, the TypeScript SDK for Claude Models on Google Cloud (Anthropic managed), the `location` option sets the GCP location, and it defaults to `global` when you provide nothing. This client, for example, uses `global`:

```ts
import { AnthropicGoogleCloud } from '@anthropic-ai/google-cloud-sdk';

const client = new AnthropicGoogleCloud({
  project: 'my-gcp-project',
  workspaceId: 'wrkspc_...',
});
```

To choose a location yourself, pass `location` to the constructor or set the environment variable `ANTHROPIC_GOOGLE_CLOUD_LOCATION`. The value feeds into the base URL, which the client derives from `project`, `location` and `workspaceId` unless `baseURL` overrides it.